A landing page or a website that can be edited after it is made and then published is something a user can ask Claude for through a marketplace plugin. The same plugin produces presentations, print material, and social content. Its name is Moda - Slides and Designs, and the user connects it and adds a brand before requesting the web page.